**I assumed a service account belongs to no workspace at all until I add it somewhere. So do I have to add it to the default workspace first?**

That assumption is off. In the Claude API, every service account already counts as a member of the default workspace, implicitly, with the `workspace_user` role. No call is needed to give it that membership.

Adding it explicitly still has a purpose: it lets you choose the role. Call the beta endpoint `POST /v1/organizations/workspaces/{workspace_id}/service_accounts` with the default workspace's ID in the path, and supply `service_account_id` plus the `workspace_role` you want, such as `"workspace_developer"`. The service account then holds the role you picked. That request needs an `org:admin`-scoped OAuth access token, and Admin API keys are not accepted.